**The Files tag of the Zoom Events API**

The Files tag has three operations, and every one is a POST, as listed in the Zoom Events API reference of the partner-built Zoom plugin in Anthropic's `knowledge-work-plugins` repository:

```
POST /zoom_events/files
POST /zoom_events/files/multipart
POST /zoom_events/files/multipart/upload
```

The first, `uploadEventFile`, uploads an events file. The second, `uploadMultipartEventFile`, uploads events multipart files. The third is summarized as "Initiate and complete the multipart file upload".